OpenSSF Scorecard automatically scores every dependency on signals like branch protection, fuzzing coverage, signed releases and maintainer activity. It runs in continuous integration (CI) and helps identify unmaintained packages. Anthropic points to it in "Preparing your security program for AI-accelerated offense," where it recommends checking the security of open-source dependencies. The reasons Anthropic gives are that most software supply chains are mostly open source, and that most open-source projects have no service-level agreement or commitment to maintain a high level of security.